**Q: Planning a rollout. What do I need to verify before shipping Claude fast mode, platform-wise?**

Start with the platform. Fast mode, which raises output tokens per second at premium pricing, is offered on four:

- Claude API
- Claude Models on Google Cloud (Anthropic managed)
- Claude Models on Google Cloud (Google managed)
- Microsoft Foundry

Next, check the model. A platform offering fast mode doesn't mean every model has it there, because the status depends on both the model and the platform. Confirm that your chosen model is available in fast mode where you call it.

Last, check the header. Some models also need the `fast-mode-2026-02-01` beta header in Messages API requests. On Microsoft Foundry, the mechanism differs: you target a deployment of a model ID ending in `-fast` and leave out `speed`.